# Decision guide: what to delete after a Claude Code disk error

Claude Code stores Bash and PowerShell output in its temporary directory, so the volume holding that directory needs free space, free inodes, and remaining quota. An inode is a resource each file uses one of, regardless of its size. Result lines opening with `Disk full:`, `Disk quota used up:`, or `Nearly out of inodes:` come after a command that ran and exited nonzero, and they tell you which directory is involved. After `Disk full:`, the command's printed output may be gone, and its own writes may have hit "No space left on device".

On macOS and Linux, measure first, substituting the directory from your message:

```bash
df -h /tmp/claude-501
df -i /tmp/claude-501
```

The first command shows which volume holds the directory and how full it is. The second shows the count of free inodes.

| Message text | What to delete on that volume |
| :- | :- |
| `Disk full: this computer's volume` | Unneeded files anywhere on it |
| `disk is full (ENOSPC)` | Unneeded files anywhere on it |
| `Disk quota used up:` | Your own files, even if free space remains |
| `disk quota is used up (EDQUOT)` | Your own files, even if free space remains |
| `Disk full: a test write` | Your own files, even if free space remains |
| `Nearly out of inodes:` | Many files, since their number counts and their size doesn't |

The two `Disk full:` variants lead to different rows, so read past the colon. After the cleanup, have Claude run the command again.